On her first day building a knitting-pattern explainer, a freelancer spends an hour fighting with a command-line install, assuming she can't call Claude through AWS until it is done.

For Claude in Amazon Bedrock, the AWS CLI is optional. It helps with credential management, and she can skip it or install it later. The prerequisite that does apply is an AWS account with Amazon Bedrock model access enabled for every Claude model she intends to use.

That check is per model, because Amazon Bedrock sets access criteria for each Claude model individually. If she wants to compare two models on the same pattern, both need access enabled in the account. The place to look is the Amazon Bedrock model access page in the AWS console.